**`classifier_category` on Cowork's `tool_decision` event**

`classifier_category` is the built-in rule that the Auto mode classifier names when it blocks a tool call, such as `"data_exfiltration"`. Cowork shows Auto mode as **Automatically approve**. The attribute is sent when content capture, the setting for content that events carry beyond metadata, includes `toolDetails`. Claude Desktop 3.1623.0 and later send it as part of Cowork's OpenTelemetry export, which Team and Enterprise plans offer.